**claude-tag-wif-gateway-sample**

`claude-tag-wif-gateway-sample` (github.com/anthropics/claude-tag-wif-gateway-sample) is Anthropic's sample Claude Tag gateway, a service you run between Claude and your internal systems. It's written in Python and licensed under Apache 2.0. Because it listens on plain HTTP, you must terminate TLS in front of it. In its `config.yaml`, set `audience` to the public address you register. Also add a `principals` entry for the **Control subject**, the reserved test identity used for the console's connection check, with this setting:

```yaml
allowed_services: []
```